**Zoom Video SDK rendering paths by platform**

The Zoom Video SDK gives Windows and macOS developers two choices, according to the Linux guide in the partner-built Zoom plugin of Anthropic's knowledge-work-plugins repository. With the Canvas API, the SDK does the rendering itself, into an HWND on Windows and into an NSView on macOS. With the Raw Data Pipe, the application receives YUV420 frames instead. On Linux the first choice is missing, which leaves the Raw Data Pipe as the sole route.